The collector at a gaming studio began rejecting Cowork's telemetry, and the DevOps lead suspected that a colleague had pasted in a different token. She hoped the change history would show the old and new values side by side.

The Claude Compliance API gives less detail than that. In the `org_cowork_otlp_settings_updated` activity, the optional field `otlp_headers_change` tells whether the OpenTelemetry export headers were set or cleared. Its value is `"cleared"`, `"set"`, `"unspecified"` or null, and header values are never included.

```
GET /v1/compliance/activities?activity_types[]=org_cowork_otlp_settings_updated
```

A value of `"cleared"` tells her the headers were removed. A value of `"set"` needs more care, because it is recorded for any non-empty submission, including resubmission of an unchanged value. It shows that headers were submitted and does not prove that they differ from the earlier ones.